Someone who submits a privacy request first needs to hear that it arrived, how it was understood and when the full answer is due. A letter covering these points names the kind of request (access, deletion, portability or correction), gives the receipt date, sums up the request in a single sentence, and sets a target date that falls no later than the statutory deadline, using the internal SLA (service-level agreement) when that is tighter. This is the acknowledgment letter template of the dsar-response skill in the privacy-legal plugin of Anthropic's claude-for-legal repository.